# What `prefix_diff.py` can and cannot tell you about a compacted capture

`prefix_diff.py` compares captured Claude API requests. For conversations that use on-demand compaction (beta `compact-2026-09-04`), its coverage depends on what the capture contains and on how the signed `compaction` block was placed.

**How it lines requests up.** After the block replaces the summarized messages, the front of the history looks nothing like the earlier request. The script aligns the two on a kept thinking block that both requests carry, and compares the kept turns (those appended after the compaction request) from there.

**Placement limits coverage.** The API accepts the block either as a standalone `assistant` message or as the first content block of the first kept message. Only with the standalone message does the script check the kept turns.

**Capturing the compaction request adds three checks:**

| Check | Compared against |
|---|---|
| Compaction request's `system` and `tools` | The conversation's |
| Adopting request's `system` and `tools` | The compaction request's |
| Range dropped from the history | The messages the compaction request carried |

The second row corresponds to one of three conditions for kept thinking to verify: `system` and `tools` must remain what the compaction request had, apart from a `defer_loading: true` tool that nothing has referenced. The other two conditions concern models: the current model must be able to read the thinking, and every compaction request since it was produced must have run on a model with preserved thinking.

The third row matters because the API may stay silent. Summarized messages re-sent behind the block can pass without an error, so the model sees the content as a summary and again verbatim, and on a model with preserved thinking the thinking in and after those messages becomes invalid.